Midway through a long agentic turn on the Claude API, the server may compact the conversation, and whatever the turn spent up to then stays charged to its token allowance. Spending from before the turn is left out, including material summarized by a compaction at the turn's start. Currently the exclusion covers only a budget carried across server-side compaction, so older history still present in the context is counted. These rules describe how compaction interacts with task budgets, a beta feature.